Exploring ideas for a planetarium's show-narration tool, a developer exports a key and tries samples from the Claude Platform docs. Most pick it up, but some cURL commands ignore the variable altogether.

Those commands authenticate through CLI sign-in and send this header:

```
Authorization: Bearer $(ant auth print-credentials --access-token)
```

Running them with a Developer API key takes one edit, after `ANTHROPIC_API_KEY` is set to the key:

```
Authorization: Bearer $ANTHROPIC_API_KEY
```

The other samples worked because SDK samples, CLI samples and cURL samples that send `x-api-key` already read `ANTHROPIC_API_KEY`. One condition applies to all of them: when the key is scoped to the organization, every Claude API sample must also name a workspace, using the `anthropic-workspace-id` header.